**Q: What styling can I put on a string in a Claude Code mod? I'd like some red text and maybe a crossed-out line.**

Both are available on the `Text` element. Put the string in `children` and give the styles as props. Six are switched on with `true`: `bold`, `italic`, `underline`, `strikethrough`, `dimColor`, and `inverse`. Two take a color value: `color` and `backgroundColor`.

```javascript
Text({ color: 'red', children: ['Red text'] })
Text({ strikethrough: true, children: ['Crossed out'] })
Text({ inverse: true, children: ['inverse'] })
Text({ backgroundColor: 'blue', children: ['On blue'] })
```

Notice that `children` is an array holding the string in each call. Inside a `ui.render` handler, you get `Text` from `$.ui.resolve(e)`.